A backend engineer has five files for a custom color scheme scattered across her desktop and doesn't know where they belong so that the Claude Desktop app's Code tab picks them up. Together they form a Claude Code mod, a plugin with a manifest, a hooks file, and code. For a colors mod named `paper`, the layout is:

```text
~/.claude/skills/paper/.claude-plugin/plugin.json
~/.claude/skills/paper/hooks/hooks.json
~/.claude/skills/paper/hooks/register.js
~/.claude/skills/paper/hooks/make-colors.js
~/.claude/skills/paper/hooks/make-colors.d.ts
```

`plugin.json` is the manifest, `hooks.json` points to the code, and `register.js` sets the colors using the `makeColors` theme builder from `make-colors.js`.

A mod under `~/.claude/skills/` loads when a session starts, so she starts a new local session in the Code tab to see the result. She needs Claude Code v2.1.324 or later there, and the terminal keeps its own colors.